The Claude Console for Claude Models on Google Cloud (Anthropic managed) is opened from the Google Cloud console: go to the Claude page there and click **Open Claude Console**. Signing in to this Anthropic organization with an email address isn't possible. Google Cloud IAM decides who gets in. Of the three predefined roles, `roles/claude.viewer` and `roles/claude.user` don't allow it, and only `roles/claude.admin` on the project does.